Forty-one seconds against a 30-minute manual baseline is the comparison given for a scan covering more than 1 billion CloudTrail logs across 17 AWS regions. The figure is reported in the Claude case study on Vega, a North American cybersecurity startup, and the scan was run by the Vega agentic cyber defense platform.